**Retrospective: why we stopped putting our orchestration mode in the system prompt**

Our agent on the Claude API has an orchestration mode, a session switch that lets `claude-opus-5-6` delegate substantive tasks to parallel subagents through a Workflow tool.

**What we had built.** The first version appended orchestration rules to the top-level `system` field whenever a user enabled the mode. It also repeated the full rule text on every turn.

**What we compared it with.** Anthropic's Python example never edits `system`, and that is how its cached prefix stays intact across toggles. Its prompt is plain: "You are a helpful general-purpose agent. Answer the user's request directly." The on or off state reaches the model solely through mid-conversation system messages, meaning system messages added as the conversation proceeds.

**Changes we made.**

1. We froze the top-level prompt and removed every reference to the mode.
2. We moved the opt-in rule, standing consent, granularity guidance and quality patterns into the Workflow tool's description, where the example keeps its heavyweight instructions.
3. We cut the reminders down until they only flip the mode and point to that description.
4. We now send the full `MODE_ENTER` text once, at activation, and afterwards only a one-line refresher every several user turns.

```python
TURNS_BETWEEN_REFRESHERS = 10
MODE_REFRESH = "Orchestration mode is still on. Use the Workflow tool; see its standing consent section."
```

**Constraint we recorded.** The design depends on mid-conversation system messages, which are available only on the models and platforms that support them. We check support before changing either one.